**Decision guide: which tool measures preserved-thinking breaks on your platform**

Claude models with preserved thinking, such as Claude Fable 5.1, bind each `thinking` block to the system prompt, tools and messages before it. A history edit between requests is a prefix break. How you observe breaks depends on where the requests go.

**Claude API.** Use the Python script `drop_block_probe.py`, a first-party tool that talks to `/v1/messages`. Supply either `ANTHROPIC_API_KEY`, which travels in `x-api-key`, or `ANTHROPIC_AUTH_TOKEN`, which travels as a bearer token. If a shell has both set, expect only the token to be used.

**Amazon Bedrock or Google Cloud Vertex AI.** The probe cannot replay captures from these platforms. Send the requests with the account's own client and inspect `input_transformations` in the responses.

**Claude API behind a gateway or proxy.** Use the probe, and route its `--self-test` through the same layer that production passes through. Such a layer can drop the `anthropic-beta` header or the `block_binding` field, and then the check does not run for that request.

**Locating the edit.** Three sources help, ranked by strength of evidence. The API's own diagnosis ranks first, the diff of consecutive request bodies second, and the harness code third. The ranking differs from the order of work. The diff and the code read are done early, because they show where to look before money is spent on replays. They are used again later: after the API names the shape of a break, they pin it to a line of code.